Eight tools are what Claude receives from the AnythingMCP plugin, even though its Claude marketplace listing advertises 180+ ready-made connectors. Two of the tool names refer to running tools, `anythingmcp_run_read_tool` and `anythingmcp_run_write_tool`. The other six are `anythingmcp_search_tools`, `anythingmcp_describe_tool`, `anythingmcp_list_connectors`, `anythingmcp_get_workspace_guide`, `anythingmcp_get_configuration_url` and `kg_how_to_obtain`. AnythingMCP turns the APIs a business already runs on into tools for Claude.